Some contract terms need the customer's awareness without being red or yellow flags. A lapsed card suspends an auto-charged subscription, and a limited post-termination export window means data should be exported on a plan made before cancelling. Governing law and venue decide where disputes go, and credits under the uptime service level agreement arrive as account credits rather than cash. The worked SaaS example for the contract-review skill in Anthropic's Small Business plugin gathers these four points under the heading "Key terms to note."